Wei, a plant geneticist on a Team plan, notices something odd. Claude's research tools work in the project she keeps for herself, but they don't work in the project her whole lab shares. She suspects a broken setting and drafts a note to her organization's Owner.

What she sees matches a current limit of Claude Science, the beta feature that adds scientific research tools to Claude. In the new version of projects, which is also in beta, Claude Science works in projects that are private to the user, but not yet in shared ones.

Wei therefore runs her analyses in her private project. To bring in her labmates, she can share an analysis or write up results together with them, both of which Claude Science supports. She can also download an analysis as a Jupyter notebook.